**Q: Surely adding a pricier second model to my coding agent just raises the bill? How could Claude's advisor tool come out at similar cost?**

It depends on what the advice saves. On coding and agent tasks, the advisor tool (`advisor_20260301`, beta) yields higher intelligence at similar cost when it reduces total tool calls and conversation length. The executor, the lower-cost model doing the work, still generates the bulk of the tokens.

Two timings drive that improvement:

1. An early first call, made once a few exploratory reads are in the transcript.
2. On difficult tasks, a final call, made after file writes and test outputs are in the transcript.

The similar-cost result is conditional on that reduction in tool calls and length.